Henrike maintains the internal software catalog at a university research institute. A climate modeling group has asked to connect Claude to Prefect Cloud, where its workflows run, and her catalog entry needs the exact name of every tool that the connection brings.

The Prefect plugin's listing in the Claude marketplace gives her the inventory. It names 15 tools:

- `docs_get_release_notes`
- `docs_search_prefect`
- `get_automations`
- `get_dashboard`
- `get_deployments`
- `get_flow_run_logs`
- `get_flow_runs`
- `get_flows`
- `get_identity`
- `get_object_schema`
- `get_task_runs`
- `get_work_pools`
- `list_authorized_workspaces`
- `orientation`
- `read_events`

Ten of the names begin with `get_` and two begin with `docs_`. The remaining three are `list_authorized_workspaces`, `orientation` and `read_events`. Henrike can copy all 15 into her entry and add the listing's statement that the plugin's hosted tools are read-only.